At the end of every run, a home-brewing assistant's backend copies out the tasting notes that the agent wrote, saves them to a separate database, and stamps each change by hand so that old recipes can be recovered. The developer suspects this code is redundant.

It is, once the notes live in a Claude Managed Agents memory store (public beta), a collection of text documents that persists across sessions. Writes the agent makes under the store's mount, `/mnt/memory/<store-name>/`, are persisted back to the store. They also produce memory versions, just as host-side `memories.update` calls do. A memory version (`memver_...`) is an immutable snapshot of one mutation, which gives an audit trail and point-in-time rollback.

The store needs `"read_write"` access, the default. On self-hosted sandboxes the writes reach other sessions only after a sync. Because writes persist and are replayed into later sessions, the agent should never save credentials, API keys or tokens there.